`rowType[]`, inside `resultSetMetaData` of a Snowflake SQL API v2 response, has entries that describe each column. The snowflake-api skill in Anthropic's claude-tag-plugins repository lists the possible `type` values: `fixed` (DECIMAL/NUMBER/INT), `real` (FLOAT/DOUBLE), `text` (VARCHAR/STRING), `binary`, `boolean`, `date`, `time`, `timestamp_ltz`, `timestamp_ntz`, `timestamp_tz`, `variant`, `object`, `array`, `geography`, `geometry` and `vector`. An entry looks like this:

```json
{"name": "COL_A", "type": "fixed", "scale": 0, "precision": 38, "nullable": true, "length": null}
```